Maren runs operations for a small logistics firm and has a server that exposes shipment lookups as tools. She wants her own terminal chatbot that can call those tools, written in the language her team already uses, TypeScript. Her laptop still has Node.js 22.

The Model Context Protocol (MCP) documentation, version 2026-07-28, includes a tutorial called "Build an MCP client". Its TypeScript version produces an LLM-powered chatbot client that connects to MCP servers, which is what Maren is after. Before she starts, her machine has to meet four requirements:

- macOS, Windows or Linux
- Node.js 24 or higher
- the latest version of `npm`
- the TypeScript MCP SDK 2.0.0 or higher

Her Node.js 22 falls short, so she upgrades to 24 or higher first. Working through the "Build an MCP Server" tutorial beforehand also helps, because it shows how clients and servers communicate.